An independent facilitator runs team workshops for small nonprofits and spends the evening before each one arranging a whiteboard by hand. He wonders whether Claude could prepare that material for him. The Miro connector listing on the claude.com marketplace pitches the connector for exactly this kind of session: it names workshops, sprint planning and product strategy sessions, and promises to help run them "sharper". The listing says the boards can be filled with Claude-generated layouts, frames, sticky notes, images, docs, diagrams, tables and more. For the facilitator, that means connecting Claude to Miro and describing the workshop he has in mind, so that Claude produces the frames and sticky notes that the group will work from. The same listing covers his occasional sprint planning and strategy clients.